**404 returned again after a replay: is the conversation unstorable?**

*My agent uses async tools on a Claude message thread. I replayed, then the next turn failed with `thread_not_found` too.*

Not necessarily. On message threads (Claude API, beta), the new messages of a continue request can trigger that error themselves. With async tools, a `tool_result` block with `status: "running"`, or a later `tool_result` for such a call, can do it even right after a replay. So can the first image in a conversation that had none, or a `compaction` block that has a summary.

Send the async results along with the full conversation in the replay, a new `"thread": {"type": "create"}` request with `system` and `tools`. A create request accepts every result that a request without `thread` accepts.